**Q: Suppose I modify some GPLv3 software and never hand a copy to anyone. What conditions apply to me? And can I sublicense GPLv3 code?**

For works you keep to yourself, there are none, so long as your license otherwise remains in force. GPLv3 section 2 lets you make, run and propagate covered works that you do not convey, without conditions. A covered work is the unmodified program or a work based on it. Propagation includes copying, distribution and making available to the public, and to "convey" is any propagation that enables other parties to make or receive copies.

Sublicensing is not allowed, and section 2 explains that section 10 makes it unnecessary. These terms are in the GPLv3 text that THIRD_PARTY_NOTICES.md in anthropics/skills reproduces for FFmpeg 7.0.2.